"Your role:" heads a three-bullet list in the system prompt of AcmeBot, the enterprise chatbot in Anthropic's role prompting example for Claude. Two of the bullets assign tasks and the last one sets the tone, so a single list tells Claude both what the persona does and how it sounds.

```text
Your role:
    - Analyze technical documents (TDDs, PRDs, RFCs)
    - Provide actionable insights for engineering, product, and ops teams
    - Maintain a professional, concise tone
```